Farah renames functions often in a large, strictly typed codebase. After Claude Code makes an edit, she checks her editor for new type errors, copies them into the conversation and lists the callers that still use the old name.

Claude Code has a category of tools for this work, called code intelligence. With it, Claude can see type errors and warnings after edits, jump to definitions and find references. There is one condition: these tools require code intelligence plugins. Running `claude` in the project without such a plugin does not provide them.

Once Farah has a code intelligence plugin in place, she can ask Claude Code for the rename and let Claude find the references to the function. The type errors and warnings that follow an edit reach Claude as tool results, which inform its next step.